**`inferenceProvider` and the credential keys in Code sessions**

In Claude Desktop on 3P (third-party), `inferenceProvider` and the provider credential keys select the inference backend and supply credentials for Code sessions, which run the embedded Claude Code engine. The credential keys are:

- `inferenceGateway*`
- `inferenceAnthropicApiKey`
- `inferenceAnthropicAws*`
- `inferenceAnthropicGoogleCloud*`
- `inferenceVertex*`
- `inferenceBedrock*`
- `inferenceFoundry*`
- `inferenceCredentialHelper*`

A Code session uses the same provider and endpoint as tasks. It uses the same credentials too, with two exceptions: when the organization's launcher starts the session, and when an SSH session uses an AWS or Google sign-in on the host.